With no `node` or `bun` available, a developer is writing a Python script to evaluate a Claude meeting-notes summariser. His draft writes result files correctly but does little else, and he wants to know what is missing.

A runner written in place of the claude-api skill's `runner-scaffold.mjs` should keep the scaffold's properties:

- `--variant`, `--model` and `--reps` flags
- rep-aware filenames with resume, a rep being one repetition of a case
- backoff
- a per-case wall-clock ceiling
- a failure sidecar file

It also needs a harness-integrity gate. This is a sha over the runner file plus `_state.json.harness_paths`, and on a mismatch the runner refuses to run until the user re-approves. That approval is the human user's to give and never a coding agent's, exactly as with the scaffold's `--approve-harness` flag.